A technical writer documenting her team's Claude integration notices that one engineer's comments mention "parts" of a message while another's mention "blocks". She is about to write two glossary entries and wants to know whether these are different things.

One entry is enough. In Claude's Messages API, the blocks in a message's `content` list are also called "parts". The two words refer to the same items. A text block, which holds human-readable text, is a part. A ToolUse block, which tells the developer's code which tool to call and what parameters to use, is also a part.

When Claude decides to use a tool, the assistant message typically holds a text block and a ToolUse block. Her glossary can describe that as a message with two blocks or with two parts, and either wording refers to the entries found in `response.content`.